# Three Kinds of Agent Building at Cox Communications, Compared

Anthropic's June 29, 2026 case study describes three separate tracks of agent work at the broadband provider Cox Communications.

| Track | Built by | What it does | Status in June 2026 |
|---|---|---|---|
| The "ami" suite | Accenture, steered by Cox | Marketing, sales, and order-fulfillment support | In use, with additions in development |
| Employee-built agents | Cox staff using Claude Code | Needs of their own, such as gaps left by enterprise systems | Roughly 2,500 Claude Code users |
| Agentic go-to-market capability | Cox and Accenture | First prospect signal through contract close | Pilot |

**The "ami" suite.** This family of Claude-based agents includes SAMI, which serves sellers. Features then in development for SAMI let a seller dictate notes between visits while the system enriches the opportunity and updates Salesforce. Further down the funnel, the suite helps order-fulfillment specialists organize and execute their work. A common knowledge base serves all of it, and the connection to Cox's tools runs through the Model Context Protocol (MCP).

**Citizen development.** Cox opened Claude Code to its broader workforce, and more than half of the roughly 2,500 adopters held non-technical roles. Their agents were separate from the enterprise systems built with Accenture; the marketing team, for one, used Claude Code to fill the gaps those systems left. Guardrails and open visibility into usage and spend kept the work governed so that it did not turn into shadow IT.

**The pilot.** Here the agent acts on its own across the funnel. It creates ads and places them via Amazon Ads, produces a tailored landing page per prospect, and moves the opportunity toward a signed contract.